**Q: Claude made me a workbook auditing our interview criteria. Our real export is large and messy. What should I ask next, and can it cope?**

Claude Opus 5.5 scans across large files and datasets before it responds, so it deals with untidy real-world numbers without oversimplifying them. A useful next step is to pick the signal you most want to believe in and have Claude test it against your data. For example: "Is the case study a real signal or are we seeing what we want to see?" Before changing a screening step because of the audit, recount one figure from the raw rows of your export. If it doesn't match, tell Claude which number is off, and it rebuilds the calculation and shows its work.